A data analyst named Priya has written a small script for her team's Claude Cowork plugin. The plugin's configuration points to the script by its full location in her own home folder, and she is about to hand the plugin to teammates whose computers have no such folder.

The create-cowork-plugin skill in Anthropic's knowledge-work-plugins repository on GitHub covers this under portability. It says to always use the `${CLAUDE_PLUGIN_ROOT}` variable for paths inside a plugin and never to hardcode paths. The rule applies to path references in hooks, which run automatically on certain events, and in MCP configs, which connect to external services. Priya should replace the hardcoded location with a path that starts from `${CLAUDE_PLUGIN_ROOT}`, both for script paths in `hooks/hooks.json` and for local server paths in `.mcp.json`.